**From production error to pull request: the Sentry Autofix sequence**

Managed Agents: Sentry Autofix, a project in Anthropic's claude-quickstarts repository, fixes a production error by pull request. It combines Claude Managed Agents with the Sentry MCP server. The order of events is as follows.

1. **Setup.** This runs in Claude Code with Sentry's Agent Plugin.
2. **Session start.** Sessions are webhook-driven, with one session for each Sentry issue.
3. **Diagnosis.** The agent reads the stack trace and Seer's root cause analysis.
4. **Reproduction.** Working in a mounted GitHub repository, the agent reproduces the bug with a failing test.
5. **Branch.** The agent pushes a branch.
6. **Pull request.** The host opens the pull request through a custom tool, so that a person reviews every fix.

Three limits apply to these sessions. Credentials stay in a vault outside the sandbox, the sandbox has no route to the open internet, and every session has a hard spend cap.

The repository has a second Sentry project with a similar name, Managed Agents: Sentry, and the two start their sessions differently. Managed Agents: Sentry is a scheduled triage agent: its deployment starts a session on a cron schedule and has no host process. It also relies on Sentry's Agent Plugin, for guided setup, and it persists a refreshable MCP OAuth credential in a vault for issue triage and Seer root-cause analysis. Autofix, by contrast, is driven by a webhook and has a host that opens the pull request.